The Notion plugin for Claude Tag can be added in either of two ways while setting up the Notion connector. If the connect form offers to include the plugin, leave that box selected. If the form makes no such offer, add the plugin on the Skills and plugins tab of the Claude Tag settings. The plugin is what lets Claude know how to call the Notion API.